A meeting recap product gives end customers a summary of a meeting they held. Claude Platform classifies offerings built on Claude as promptable or non-promptable, and a recap is non-promptable, for the reason of limited instructions, if only the developer writes the instructions and end customers can't add to or change them. It is promptable if end customers can get open-ended output by tailoring the instructions in their own words, prompting edits to the recap, or opening a chat.